A ticket-resale marketplace has an engineering lead planning which Claude jobs to upgrade first. None uses reasoning today. One flags listings by event type, one is an agent that fixes failing builds, and one answers buyers in a live help window.

On Claude Sonnet 5.6 thinking can't be turned off, and thinking takes time, so the advice depends on the workload. The listing flagger is a classifier, and classifiers are recommended to move. The build fixer falls under coding, agents and documents, which are also recommended to move. The help window is chat and support, where the recommendation is to test first, since replies can start later.

For that test, the lead sets `output_config={"effort": "low"}` to minimize thinking and raises `max_tokens` by about 1,024 in the Messages API request, then measures how long buyers wait.